A platform team runs one Claude service through Amazon Bedrock and another directly on the Claude API. They want to know how much timing detail each service can show on their monitoring dashboard.

The answer depends on which kind of OpenTelemetry span (one timed step) is involved. Claude SDK spans, emitted inside the team's own process for each request and each tool that the tool-runner helper executes, are available on the Claude API, Amazon Bedrock, Google Vertex AI and Microsoft Foundry. Both services can produce them.

Server-side API spans, which cover model runs, server-side tools such as `web_search`, context compactions and Managed Agents turns, are available on the Claude API only. The Bedrock service will therefore show SDK spans without those inner steps, and the same holds on Vertex AI and Foundry. Both kinds were in beta as of October 13, 2026, so names and attributes can change.